**A first-run question that waits for a click**

An accountant getting started with Cowork sees a row of clickable job labels, and nothing moves on until she chooses one. Her colleague, a developer, finds the matching type in the TypeScript Agent SDK and asks whether he could pass in his own list of jobs.

The row comes from the `ShowOnboardingRolePicker` tool. During Cowork onboarding it renders a role-picker chip row so the user can pick a role and get a matching plugin installed. The call blocks until the user responds, which accounts for the wait. A custom list can't be sent through the tool, because it takes no arguments and the client defines the roles:

```typescript
type ShowOnboardingRolePickerInput = {};
```

The accountant only needs to click the role that describes her work.